"Accessing Claude with the API" is the opening module of the Claude Academy course "Claude with Google Cloud's Vertex AI". Its lessons are Accessing the API, Vertex AI Setup, Making a request, Multi-turn conversations, System prompts, Temperature, Response streaming, Controlling model output and Structured data. A quiz on accessing Claude with the API ends the module.